Rewriting a prompt, adding new UI, swapping out a built-in feature, or giving Claude Code a capability it did not have before can each be done with a small function written in TypeScript. Anthropic calls these functions mods. The company announced them on October 1, 2026, in an article titled "Customize Claude Code with mods."